# Test plan for a Python async tools loop

These cases exercise the bookkeeping of an agent loop that uses async tools on the Claude Messages API, where slow calls are answered with a `"running"` result first and a final result later. The API reads a call's state only from the conversation, so each test inspects `messages`.

**Case 1: bad tool calls.** Feed the loop a call with a required input missing, a call to a tool name it doesn't know, and a call whose handler raises. Expect three `tool_result` blocks with `"status": "failed"` and a loop that keeps going. A crash here loses Claude's response and the late results gathered in that pass.

**Case 2: truncated response.** Return `stop_reason` `max_tokens`, which can cut a tool call short. Expect the loop to stop and the response to be absent from `messages`. Every stop reason apart from `tool_use` and `end_turn` gets this treatment.

**Case 3: empty response.** After a running result, return `end_turn` with no content. Expect no assistant message to be added.

**Case 4: result after an omitted response.** Continue case 3 and let the slow call finish. Expect the last `user` message to be rebuilt, with the final result replacing the running one for that `tool_use_id`. This expectation holds for a final result following a first running result. A loop with progress updates follows other rules and needs its own cases.

**Case 5: exit with work in flight.** Raise an error while one call has finished and another is running. Expect the finished call's result, plus a failed result for the other, such as "This tool call was stopped before it finished. Its outcome is unknown." Confirm that the stop signal was set, `executor.shutdown(wait=False, cancel_futures=True)` ran, no request went out from the `finally` block, and `messages` was saved for a later resend.